**EFS Test setup shows a whole list of failed role checks. That has to mean the setup template is broken, right? We deployed it unmodified.**

Not necessarily. With Enterprise Frontier Safeguards (EFS, in beta) storage on Amazon S3, one AWS organization policy that refuses Anthropic can produce every failure in that list, starting with "Anthropic could not assume the verify role". First confirm that the deployment completed with the **Connect storage** dialog's file or values, in the AWS account and region you entered, and that you ran its command exactly as displayed. If both check out, look for an organization policy blocking Anthropic. When a policy is responsible, the setup files can stay as they are.